# A strict validator turns away valid uploads

A toy company validates incoming JSON before its screening code runs, and the schema demands both a list and an explanation on every label result. Most uploads fail it. The service is an AI security server for Inference hooks (Claude Enterprise only), receiving file frames from file checks, which are in beta.

The `sensitivity_labels` object is always present, but its extra fields depend on its `type`:

| `type` | Extra field |
| --- | --- |
| `found` | `labels` |
| `unreadable` | `reason` |
| `not_checked` | `reason` |
| `not_applicable` | none |

Write one schema branch per value. Let `reason` be nullable, because `null` is what Anthropic sends when no named reason fits. This object is valid:

```json
{"type": "not_checked", "reason": null}
```

The fix matters because an error status from the validator is a webhook failure, and the organization's failure handling then applies instead of a verdict.